A default read of a Slack channel through the Claude Tag API (Claude Enterprise only, beta) shows just its stored settings, so anything it inherits appears as `null`. To see what applies once the workspace and the organization's Slack defaults are counted, ask for inherited values. Such a response always has non-null `enabled` and `guest_policy` fields. Any `GET` that returns channels or workspaces supports the switch: set the query parameter `include_inherited` to `true` (`includeInherited` in Java and PHP, `IncludeInherited` in C# and Go). It defaults to `false`.